A print shop's quoting tool asks Claude Opus 5.6 to total paper, ink and finishing costs. To make parsing easy, the prompt says to reply with only the number, and the developer runs it at `low` effort for speed. Now and then a quote comes out wrong.

This matches a known behavior. Under adaptive thinking, Claude determines per request whether to reason, and effort sets how readily it does so. When asked for only a number at `low` or `medium` effort, Claude Opus 5.6 (`claude-opus-5-6`) occasionally skips steps and miscalculates.

The prevention is to have the model work out calculations. For the quoting tool, that means replacing the number-only request with one in which Claude Opus 5.6 works through the arithmetic. Moving from `low` to `medium` alone doesn't address the problem, since both levels are affected.